The job-post-builder offer letter template in Anthropic's Small Business plugin has two optional compensation paragraphs, one for equity and one for bonus, and each is deleted entirely when it does not apply. The equity paragraph covers a grant of shares or options at fair market value on the date of grant, subject to Board of Directors approval and the company's equity incentive plan, with a vesting schedule. The bonus paragraph names a target amount or percentage of base salary, subject to company and individual performance.